"AI operators" is Dust's name for the people closest to the work, who in its view build the most useful AI agents. Examples include a RevOps lead automating deal prep, a chief of staff rebuilding onboarding and a support manager who turns ticket routing into a system. Stanislas Polu, co-founder and CTO of the agent platform Dust, said of them: "They're not always engineers." He set Dust's goal as agents accurate and capable enough that enterprise teams trust them with real work, adding, "You can't save time with AI you don't trust."